**OpenTelemetry API spans: coverage and setup**

OpenTelemetry API spans are a Claude beta covering the Messages API and Managed Agents. The spans go to destinations, which are added through the Admin API or the Console. On Claude Platform on AWS, a destination is added through Amazon's gateway with SigV4 and IAM, or through the Console. Amazon Bedrock, Vertex AI and Microsoft Foundry have no API spans and offer only SDK spans, the beta traces that the SDKs emit in the application.